# Reference: what the regulatory-legal profile holds

Running `/regulatory-legal:customize`, a skill in the regulatory-legal plugin of Anthropic's claude-for-legal GitHub repository, has Claude lay out the user's regulatory practice profile in nine groups, with a one-line summary of every current value.

1. **Company / who you are.** This group holds the company name, industry, jurisdictions, stage and practice setting. All 12 claude-for-legal plugins share these values through `~/.claude/plugins/config/claude-for-legal/company-profile.md`, so the skill writes edits there and has Claude tell the user that all 12 plugins are affected.
2. **Regulators we watch.** The agencies, bodies, SROs and state regulators in scope appear here, each marked "leading" (most likely to drive policy impact) or "monitor".
3. **Policy library.** It records which internal policies are indexed, the path to each one and each policy's owner.
4. **Materiality threshold.** This setting governs how significant a regulatory change is considered.
5. **Gap response process.** It names who triages, the SLA for each severity and the downstream owners, which are policy, product and training.
6. **Feed configuration.** Regulator feeds, paid feed connectors, the digest channel and the cadence of the `/reg-feed-watcher` sweep (the skill's pass over the feeds) belong in this group.
7. **People.** This group lists regulatory counsel, policy owners, the comment drafter and the escalation chain.
8. **Workflow.** Matter workspaces, the open gaps tracker, the comment deadline tracker and digest publication cadence are set here.
9. **Integrations.** It shows the status of regulatory feeds, Slack and document storage, along with fallbacks.